The `single-agent-loop` skill, published in Anthropic's single-agent-loop-kit repository, ends a rerun with a second check-in. After extra reps (repeated runs of selected tasks) have been made on the old and new sides, Claude compares the two rerun variants. It then reports each task over all of its reps on each side, counting the first run too, and checks in again with keep, fix or revert. The skill notes that more reps make a small effect less likely, not impossible, so Claude is told to say how many reps the answer rests on.